Seeing a demo took no booking, since attendees could drop by between sessions, whereas an office hours slot had to be signed up for ahead of time. Both were available all day, alongside a program that included Founder stage talks, Builder stage talks and a workshop. The event organized this way was Code w/ Claude 2026 Tokyo, whose agenda gave all times in Japan Standard Time (JST).